Greta, who reviews tooling upgrades for a small web shop, reads that Claude Code started checking shell commands that feed a file in with the less-than sign. A coworker on a slightly newer version says no such check exists. She wants to know who is right.

Both describe real releases. Claude Code 2.1.232 made Bash input redirections (`< file`) permission-checked like their argument spellings, meaning a file supplied through `<` was checked as it would be when passed as an argument. The change applied on all platforms.

Version 2.1.233 then reverted it, together with the 2.1.232 Bash permission change for Cygwin-style symlinks on Windows. The 2.1.233 changelog entry said that "a narrower version will return in a later release". Greta read about 2.1.232, while her coworker is describing 2.1.233.